The initiating-coverage report template in Anthropic's anthropics/financial-services repository subdivides three of the main headings in its table of contents. Company Overview has four parts: Business Description & History, Management & Ownership, Products & Technology, and Customers & Go-to-Market. Financial Analysis & Performance has two: Historical Performance and Financial Projections. Industry Overview & Competitive Landscape has three: Market Size & TAM, Competitive Analysis and Industry Trends. TAM stands for total addressable market.